An architecture studio's agent can launch a long daylight simulation after a partner approves it. The developer notices that the simulation keeps burning compute and the approval pop-up stays on screen even when the client no longer needs either one. Both helper functions were written with two parameters, a tool name and its input.

That signature fits the basic streaming loop for custom tools in Claude Managed Agents. The TypeScript reference custom tool loop (`@anthropic-ai/sdk` 1.19.0 or later) passes a third argument, an `AbortSignal`, to the two functions the developer writes: `callTool`, which runs the tool, and `approvedByUser`, which asks the person.

```typescript
const approved = await approvedByUser(call.name, call.input, signal);
text = await callTool(call.name, call.input, signal);
```

Both functions should stop when the signal aborts. For this studio, `callTool` should cancel the simulation and `approvedByUser` should dismiss the pop-up.